**Keeping a prompt loop going after one call fails (Claude Agent SDK)**

When several prompts run one after another, a failure on one should be reported while the rest still run. Filtering for success results covers only the messages, because an exception follows the error result. Put `try`/`catch` (TypeScript) or `try`/`except` (Python) inside the loop, around the message iteration. The exception comes from the single-shot `query()`, which yields the error result first and then throws or raises.

```typescript
for (const prompt of prompts) {
  try {
    for await (const message of query({ prompt, options })) {
      if (message.type === "result" && message.subtype === "success") {
        console.log(message.result);
      }
    }
  } catch (error) {
    console.error(`Call failed: ${error}`);
  }
}
```